The canva-creator skill in Anthropic's small-business plugin tells Claude to build its manifest of needed images slot by slot, not one row per design. When a Canva template has more slots than the brief has photos, Claude is to state the gap and wait for the owner's choice before generating:

```
The "3-product carousel" template has 3 image slots. The brief gave me
1 photo. How should I fill the other 2?

1. Reuse the same photo across all 3 slots
2. I'll send you 2 more photos
3. Pick a single-image template
```